Working code for Zoom Apps features such as guest mode, breakout rooms, collaborate mode, app communication, In-Client OAuth, a quick start and the Layers immersive and camera modes sits in `examples/`. Lookups for APIs, events, the Layers API, OAuth or Zoom Mail go to `references/`, while common issues, debugging and migration are in `troubleshooting/`. Architecture, running contexts and security are explained in `concepts/`. Those four folders make up the documentation layout of the Zoom plugin's zoom-apps-sdk skill.